Fantasy football fans paste a link to a statistics page and ask a draft-advice bot to rank players by a custom formula. The developer reads the page with one service and rents a small server to do the arithmetic.

Two Claude API tools cover both steps: web fetch retrieves the page, and the code execution tool runs the calculation. Combining them also removes the execution charge. When a request includes `web_fetch_20260209` (or later) or `web_search_20260209` (or later), code execution tool calls cost nothing beyond standard input and output tokens.

The tool version matters. Without one of those qualifying versions in the request, code execution is billed by execution time. Web fetch has no charge beyond tokens for the fetched content, while web search keeps its own price of $10 USD per 1,000 searches on the Claude API.